A developer digitizing scanned order forms has written code that enlarges part of an image when Claude asks. Her program returns one enlargement and stops, yet sometimes a single closer look is not enough.

The Claude Cookbook zoom tool is meant to run in a loop, shown in a Python notebook that uses claude-fable-5. One user message carries both the question and the image to Claude. Claude sees the image in 28-by-28-pixel patches, and when a detail is too small it calls `zoom(x1, y1, x2, y2)` in pixel coordinates. The developer's `handle_zoom()` implementation crops that region from the full-resolution original and returns it magnified.

That exchange of zoom call and magnified crop repeats until Claude answers. Her program should therefore keep serving crops for as long as Claude requests them. Each call re-sends the conversation plus a crop, so it uses extra tokens.